**Signature moves in Chat, Claude Code and Claude Cowork**

Anthropic's AI Fluency Index is a research effort that studies how people get better at working with Claude over time. Its early data came from Chat. Anthropic later extended it to Claude Code and Claude Cowork, and it covers over 50,000 conversations measured against 11 behavioral AI fluency indicators.

Across the three products, fluency has a common structure, but people enter it through different doors. The Index calls each entry point a *signature move*: the gateway behavior whose presence most reliably lifts the other fluency indicators. Training for a given product should teach that product's signature move before anything else.

In Chat, the signature move is iterating, which means refining a result through follow-up turns. People who iterate show stronger fluency on every other dimension that the Index measures. People who send a single message and leave show almost no critical evaluation. The follow-up turns create the space in which the other skills develop, so a Chat course that doesn't establish iteration early struggles to build on anything.

Claude Code and Claude Cowork are agentic surfaces, and both share a different signature move: clarifying the goal. The user states clearly what is wanted before Claude starts working. Those who do so also specify format more often, set interaction style more deliberately and break tasks down more effectively. On these two products, goal clarity clusters with the whole range of behaviors for shaping Claude's output in a way that iteration does not. A Claude Code or Claude Cowork course that skips goal clarity produces users who hand off vague requests and then wonder why the output missed the mark.